To move the logging of `mcp-proxy` in a Claude Enterprise MCP tunnel stack away from its default of `info`, pick one of the three other levels: `debug`, `warn` or `error`. The choice concerns `mcp-proxy` only, as the proxy settings don't configure a forward proxy. The field that carries it is `log_level`. In `config/mcp-proxy.yaml` on Docker Compose, selecting `error` takes one line, followed by applying the change on a running install:

```yaml
log_level: error
```